**Who does what when a customer keeps the storage**

Suppose your company builds on Claude Platform and one of its customers will hold the storage themselves. The customer creates the bucket, in Amazon S3 or Google Cloud Storage, and creates a key too if one is used. Registration of that bucket falls to you, and so does the later step of linking a workspace to the customer. This split is how Enterprise Frontier Safeguards (EFS) handles a customer's own bucket and key.